Reconciliation in the Python SDK's `EnvironmentWorker` is the process that aligns a session's local memory directory with the memory store on the server, and it works file by file. A change that exists only locally is uploaded. A change that exists only on the server is downloaded. If the same file is in conflict, the server version is taken and a warning is given. The docker-memory demo in anthropics/claude-quickstarts uses this behavior.